Six of the seven restrictions in the Claude Code settings comparison table are marked for a single example file. With it, the Bash tool needs approval, web fetch and search tools are denied, hooks and permission `allow` / `ask` / `deny` rules defined by users or projects are blocked, plugin marketplaces are blocked, and `--dangerously-skip-permissions` is disabled. The one restriction it lacks is forcing Bash to run inside a sandbox. That file is `settings-strict.json`, found in `examples/settings` of the anthropics/claude-code repository as a community-maintained snippet that may be unsupported or incorrect.